To see which Slack channels a name pattern like `inc-*` currently catches in Claude Tag, find the rule's row on the **Channels** tab and open it. The **Matching channels** section names the channels from that tab that fit the pattern, and the bundles the rule attaches are listed as well. Owners get two further controls: **Add bundle**, and **Delete rule** inside the **⋮** menu. All of this sits on the channel rule's own page.